On a Monday morning, Owen's meeting-notes service for a logistics company sits idle even though a Zoom call is underway. It has received no notification from Zoom, and Owen considers writing a loop that keeps asking Zoom where to connect.

That loop is not part of the design. In the RTMS bot guide of the partner-built Zoom plugin, in Anthropic's anthropics/knowledge-work-plugins repository, a bot using RTMS (Real-Time Media Streams) waits for the `meeting.rtms_started` webhook after RTMS is triggered. Zoom sends the signaling and media WebSocket URLs in that webhook, and the bot needs them for the next two connection steps.

The guide states the consequence directly: "No webhook = RTMS unavailable (no polling fallback)". Owen should therefore drop the polling idea. The prerequisites worth checking are a publicly accessible HTTPS webhook endpoint and an event subscription to `meeting.rtms_started`.